Computer use is a beta capability that lets Claude operate a person's computer directly in Claude Cowork and Claude Code. When it is enabled and Claude has no connector or tool for the task, Claude may click, type, and open apps as a person would. It can work in the browser, open files, and run dev tools, and enabling it is the only setup. It is available on Pro, Max, and Ultra plans in the Claude Desktop app for macOS and Windows. The capability carries risks, because no sandbox sits between Claude and the applications.